**Q: I've been assuming the Anthropic Python SDK is only for calling models and that I'd need hand-written HTTP requests to script things like user invites and workspaces. Still right?**

No, the Python SDK can do that work. According to the August 2026 Claude Cookbook recipe "Manage your organization with the Admin API," the Admin API, which handles organization management, is available in the Python SDK through `client.beta.organization`. Note that this path sits under the SDK's `beta` namespace. The recipe uses it for five jobs: inviting users, creating workspaces, auditing API keys, provisioning service accounts and reading rate limits. An onboarding script that invites a new teammate and creates a workspace for their project can therefore be written with the SDK client.